Four hours without a new object under `slab/` or `safeguards-data/slab/` is the point to contact your Anthropic account team. A workspace with no previous bucket normally starts using your Amazon S3 bucket within 10 minutes, and a longer wait can still happen when setup succeeded. Human review follows a separate schedule: where the same change switches off Anthropic Human Review, allow up to 2 hours, during which Anthropic's reviewers might keep looking at the workspace's data. These time frames belong to customer-owned storage, the Enterprise Frontier Safeguards (beta) option for holding Sealed Safety Data in your own cloud account.